**How to check a bibliography with the OpenAlex connector for Claude**

The OpenAlex connector lets Claude work with OpenAlex, an open index of scholarly research. These steps follow the capabilities that its Claude marketplace listing describes.

1. **Sign in.** Add the connector to Claude and sign in with an OpenAlex account, which is free. The connector runs on your own API budget. That budget includes $1 of usage per day at no charge, and you can get more through prepaid usage or a plan.

2. **Paste the bibliography.** Give Claude the reference list and ask for it to be checked. The listing says that every reference is checked against the index.

3. **Review the outcome.** The check does two things to the list: it fills in DOIs, and it flags fabricated citations.

4. **Follow the citations of a paper that matters.** The connector can trace citations in both directions. Ask who cites the paper to see the work that refers to it, or ask what it builds on to see the work behind it.

5. **Look for further papers.** Two kinds of search are available. Keyword search accepts Boolean operators. Semantic search takes a sentence describing what you are looking for and finds papers that match its meaning.